External validation of an Okta token depends on published signing keys. For tokens issued directly by the org authorization server (the one at `/oauth2/v1/token`, whose path carries no authorization server ID), Okta publishes none, so outside parties have no way to validate them. A workload federating to the Claude API through Workload Identity Federation must for that reason get its token from an Okta custom authorization server, which may be the `default` one.